`HTTP 403 Forbidden` in the tunnel client's log, or a 403 failure during setup, is what a Claude Enterprise MCP tunnel shows when an egress address is missing from the organization's allowed addresses. An Owner or Primary Owner resolves this by adding the address for every cluster, host, or forward proxy involved. The control at work is the Claude IP allowlist, which applies to setup tokens and connect tokens in organizations that have one.